Thi Ha runs a plotting tool that attracts a lively crowd of volunteers. Download numbers are modest, but strangers send in improvements all the time, and she spends her weekends reviewing and merging them. She wants to know if building that community qualifies her for free Claude access.

Anthropic's Claude for Open Source Program, which offers 6 months of free Claude Max 20x, names community builders as one group that should apply. The test is that one of your repos has had 20 or more unique external contributors with merged pull requests in the last 12 months.

So Thi Ha counts distinct outside people, each with at least one merged pull request, on a single repository, over the past 12 months. Someone who sent ten patches counts once. If her plotting tool reaches 20 such contributors, she fits the category.